`client.beta.agents.create` in the Python SDK defines a self-delegating research assistant for Claude Managed Agents (beta) in a single call. It receives a `name`, a `model`, a `system` prompt, `tools`, a `multiagent` block and a `description`. The `description` states the agent's job and also what a spawned copy of it is for.

```python
agent = client.beta.agents.create(
    name="Research assistant",
    description="Researches a question end to end. A copy can be spawned to own one well-scoped sub-question.",
    model="claude-opus-5-6",
    system="Delegate each independent sub-question to a copy of yourself, then verify and combine the reports. Start a workflow run when dozens of sources need reading.",
    tools=[{"type": "agent_toolset_20260401",
            "default_config": {"permission_policy": {"type": "auto"}},
            "configs": [{"name": n, "enabled": True} for n in ("web_fetch", "web_search")]}],
    multiagent={"type": "multiagent_20261001",
                "subagents": {"type": "enabled", "predefined_agents": [{"type": "self"}]},
                "workflows": {"type": "enabled"}},
)
```